`access_token` and `expires_in` are the two fields that the Zoom plugin's WebSocket guide, in Anthropic's knowledge-work-plugins repository, reads from Zoom's OAuth token response. The first is the token itself, and the second is its lifetime, usually 3600 seconds. The guide says Zoom access tokens expire after 1 hour and tells developers to implement a refresh before that expiration.

```javascript
return {
  accessToken: response.data.access_token,
  expiresIn: response.data.expires_in // Usually 3600 seconds (1 hour)
};
```